# Code review: a `claude plugin eval` command with three problems

A teammate proposed this line for running a Claude Code plugin's eval cases, which read fixtures in `/data`, write and edit files, and run tests:

```bash
claude plugin eval --tag smoke --allow-tools Read Write Edit Bash ./my-plugin
```

**The target is in the wrong place.** `--allow-tools` takes a list, so `./my-plugin` is read as one more tool value instead of as the plugin to test. The same trap applies to `--tag` and `--disallow-tools`, which also take lists, and to `--json`, which takes an optional path. Move the target to the front.

**Plain `Read` does not open `/data`.** Naming `Read`, `Glob` or `Grep` by itself doesn't pre-approve every path on the machine. A `Read` rule with a leading `//` is needed: `Read(//data/**)`. On native Windows, `C:\data` would be written `Read(//c/data/**)`.

**`Bash` is broader than required.** Grants apply to all cases in the run, and these cases only run tests, so `Bash(npm test *)` is enough. Whichever form is granted, commands execute in Claude Code's OS-level sandbox: they can write only inside the run's workspace, cannot read the home directory or Claude Code configuration, and reach only domains granted through a `WebFetch(domain:...)` rule. If the tests call a host, grant it explicitly.

**The filter is fine.** `--tag smoke` keeps cases that have that tag, and listing several tags keeps cases with any of them. `--case <glob>` would filter by case name instead.

Revised:

```bash
claude plugin eval ./my-plugin --tag smoke \
  --allow-tools Write Edit "Bash(npm test *)" "Read(//data/**)" "WebFetch(domain:example.com)"
```